**Worked example: a C# console report of message batches**

A developer wants a small program that lists message batches from the Claude API using the Anthropic C# SDK. It has two modes: print everything, or print one page each time the user presses Enter.

She begins with the client. By default, the SDK tolerates the rare response that does not match its expected type, and raises `AnthropicInvalidDataException` only when the affected property is accessed directly. She would rather have responses checked at the start, so she enables `ResponseValidation` client-wide. The alternatives were calling `Validate()` on a response object or setting `ResponseValidation = true` for one call through `WithOptions`.

```csharp
using System;
using Anthropic;

AnthropicClient client = new() { ResponseValidation = true };
var page = await client.Messages.Batches.List();
```

For the first mode, `Paginate()` is enough. It returns an `IAsyncEnumerable` that walks item by item across all pages and requests more pages when required:

```csharp
await foreach (var item in page.Paginate())
{
    Console.WriteLine(item);
}
```

The second mode needs control over each fetch. She prints `Items`, stops when `HasNext()` returns false, and otherwise waits for the user before awaiting `Next()`:

```csharp
while (true)
{
    foreach (var item in page.Items)
    {
        Console.WriteLine(item);
    }
    if (!page.HasNext())
    {
        break;
    }
    Console.ReadLine();
    page = await page.Next();
}
```

Note that `Items` is a property, while `HasNext` and `Next` are methods, and the result of `Next()` replaces the `page` variable.